A small architecture firm exposes its project archive to Claude with a Claude Enterprise MCP tunnel on Docker Compose. After rebuilding the `data/` directory and running setup, the firm's IT contractor has a new certificate authority (CA) and wants proof that the two certificate files on disk belong together.

OpenSSL 3 answers that. From the deployment directory on the first host, run:

```bash
sudo openssl verify -no-CApath -no-CAstore -CAfile data/ca.crt data/tls.crt
```

Here `data/ca.crt` is the stored CA and `data/tls.crt` is the proxy's stored server certificate. `OK` means the CA signed the certificate, and the switch to the CA that setup added can continue. Anything else means stopping and revoking nothing. Research preview tunnels in claude.ai use this procedure only when on release 3.0.0 or later.